An elevator service dispatcher built on Claude Opus 5.6 reads a fault report, fetches the unit's history, and then finds a technician. Its developer holds two beliefs: that reasoning will follow every single result, and that several calls in a row are impossible without that reasoning.

Neither belief matches how interleaved thinking, Claude Platform's thinking between tool calls, works. The feature belongs to adaptive thinking, so Claude Opus 5.6 determines when a result needs more thought, and it often skips thinking when the next call is obvious. Chaining is a separate matter. Tool calls can be chained with or without interleaved thinking, which changes only where thinking appears in the turn.

To get more reflection, the developer can raise effort or add this system prompt line:

```text
After each tool result, reflect on what it shows and plan your next step before you act.
```